**What do the Claude Code `vcs.*` attributes contain?**

*Enabled `OTEL_METRICS_INCLUDE_REPOSITORY`. Which keys do I get, and where do the values come from?*

Claude Code (v2.1.269 or later) reads the repository's `origin` remote once per session and derives up to four OpenTelemetry attributes from it:

- `vcs.repository.url.full` holds the browser URL with `.git` removed, for example `https://github.com/example-org/example-repo`.
- `vcs.owner.name` holds the owner or group path, such as `example-org`. It is left out when the remote's path has only one segment.
- `vcs.repository.name` holds the bare name, such as `example-repo`.
- `vcs.provider.name` is `github`, `gitlab`, `bitbucket`, or `gitea` when the remote's host or URL shape matches one of those providers, and is missing otherwise.